**When our admin accepted a risk in Security Center, she typed an explanation. I expected that text in our SIEM but it's nowhere. Which field holds it?**

None that the Compliance API returns. The claude.ai Security posture page (headed Security Center) can ask a question when someone records an attestation, and in some cases an answer is mandatory. The page saves that answer with the attestation as its comment, with a limit of 2,000 characters.

The comment doesn't reach your security tools through the API. An Activity Feed activity never contains it and gives no sign that one was written, so you can't infer its presence from the event. The current-results endpoint leaves comments out as well.